Code that parses a workspace's rate limits from the Claude API's beta List Workspace Rate Limits endpoint sees two top-level fields, `data` and `next_page`. Every element of `data` describes one rate-limit group through six fields: `group`, `limits`, `models`, `rate_limit_id`, `workspace_id` and `type`, the last of which is always the string `"workspace_rate_limit"`. The object type of these elements is called `BetaWorkspaceRateLimit`.